# Anatomy of a Claude Code Usage Report response

The Claude Code Usage Report is a beta endpoint of the Claude API, `GET /v1/organizations/usage_report/claude_code`, that returns daily aggregated usage metrics for an organization's Claude Code users. A successful call (HTTP 200) returns a JSON object of type `BetaClaudeCodeUsageReport` with three top-level fields. The `data` field is the array of usage records, `has_more` says whether further records exist beyond the current page, and `next_page` carries the cursor for reaching them.

Every record in `data` has nine fields: `actor`, `core_metrics`, `customer_type`, `date`, `is_remote`, `model_breakdown`, `organization_id`, `terminal_type` and `tool_actions`. A tenth, `subscription_type`, is optional.

Three of these fields say who worked, when and where. This excerpt omits the rest of the record:

```json
{
  "actor": {
    "email_address": "user@example.com",
    "type": "user_actor"
  },
  "date": "2025-08-08T00:00:00Z",
  "terminal_type": "iTerm.app"
}
```

The `actor` is the user or API key that performed the Claude Code actions. A human user has the type `"user_actor"` and is identified by `email_address`. An API key instead has the type `"api_actor"` and an `api_key_name`.

The `date` is the UTC day that the metrics cover, written as an RFC 3339 timestamp at midnight UTC. Its format differs from the request side, where the `starting_at` query parameter takes a plain YYYY-MM-DD date with no time part.

The `terminal_type` is a string naming the terminal or environment in which Claude Code ran, here `"iTerm.app"`.